**Orchestrating many subagents at once in Claude Code**

When work in Claude Code calls for many subagents to be orchestrated at the same time, there is an account of how the Claude Code team itself handles it. That account is the claude.com blog post "A harness for every task". The mechanism that the team relies on there to orchestrate its many subagents is called dynamic workflows.